The office manager of a small engineering firm arranges site visits for her colleagues. Before she suggests an airline add-on for Claude to the team, she wants the exact list of functions that it comes with, so she can match them to her weekly chores.

The Claude marketplace listing for the official Turkish Airlines MCP App names eight tools:

- `flight-status`
- `flight-status-by-route`
- `search_flights`
- `search_inbound_flights`
- `get_city_guide`
- `get_airline_promotions`
- `get_booking_details`
- `get_booking_baggage_allowance`

The names line up with what the listing says the app does inside Claude: checking live status, searching and comparing flights, browsing city guides, discovering promotions, and looking up booking details and baggage allowance. When she copies the names into her note to the team, she keeps the spelling exact. The two status tools are written with hyphens, and the other six use underscores.